**We make offers all the time. Is there a way to keep my templates and tone attached in Claude Cowork so I'm not starting over with each candidate?**

Yes: create a project from the role's offers folder. In Claude Cowork, your working folder is the folder on your machine that Claude reads from and writes to, for instance `Hiring / Senior-PM-Growth / offers`, holding the offer letter template, comp approval, benefits one-pager, and candidate summary. Creating a project from that folder keeps your templates and tone attached. This step is recommended when you run offers regularly. For a single offer, giving Claude access to the folder in the Claude desktop app is enough to get going.